A property-management startup needs an agent to fill in utility-transfer forms on various websites, switch between tabs, and notice when a confirmation PDF downloads. The prototype drives a full desktop from screenshots alone, although all the work happens in web pages.

The browser use tool, `browser_toolset_20260801`, launched August 19, 2026, is the closer fit. It is a client toolset: the startup's application hosts the browser that gets driven. It works inside a browser viewport, not a whole desktop, and reads the page itself, including its accessibility tree, elements, forms, and tabs.

On top of screenshot-and-click control, it adds element references, form input, tab management, and download reporting. File upload is opt-in, so the team must turn it on if a form asks for a lease scan. At launch on the Claude API it supported Claude Fable 5, Claude Mythos 5, Claude Opus 5, Claude Sonnet 5, and Claude Opus 4.8.